**Using Claude's voice mode in a noisy place**

Background noise can make it hard for Claude to tell a speaker's voice from the sounds around it, for instance on a busy street, in a crowded room, or beside other conversations. The default hands-free mode listens all the time and works best where it is quiet. A more reliable option in these conditions is to hold a button while talking and let go when finished, so that the user decides when Claude listens. Voice mode in the Claude apps calls this push-to-talk mode.